**Exercise: port a forced tool call to Claude Opus 5.6 in Python**

This Python SDK call runs on Claude Opus 5. Rewrite it for `claude-opus-5-6`, then answer the three questions.

```python
client.messages.create(
    model="claude-opus-5",
    max_tokens=1024,
    tools=tools,
    tool_choice={"type": "tool", "name": "get_weather"},
    messages=[{"role": "user", "content": "What is the weather in Paris?"}],
)
```

1. Would `tool_choice` type `any` work instead?
2. Which response must the caller now be ready for?
3. Should every tool be strict in production code?

**Solution**

```python
client.messages.create(
    model="claude-opus-5-6",
    max_tokens=1024,
    tools=[{**tool, "strict": True} for tool in tools],
    tool_choice={"type": "auto"},
    messages=[
        {
            "role": "user",
            "content": "What is the weather in Paris? Use the get_weather tool.",
        }
    ],
)
```

The rewrite sets the type to `auto`, turns on strict tool use, and names the tool in the prompt so that the model knows when it applies. Structured outputs are the alternative to strict tool use.

1. No. Claude Opus 5.6 returns a 400 error for `any` as it does for `tool`, and the token counting endpoint rejects both as well.
2. A response that contains no `tool_use` block, since Claude Opus 5.6 might not call the tool.
3. No. The solution makes all tools strict, but real code adds `strict: true` only to custom tools whose `input_schema` fits the JSON Schema limitations; for instance, each object must set `additionalProperties: false`. The field is `inputSchema` in Java and PHP and `InputSchema` in C# and Go. Strict tools also call for removing nonstandard schema keywords and for handling output that fails the schema.